A value like `~1,240 / ~310` in a TRES Finance rollup proposal carries tildes for a reason. Each candidate rule has a "Preview matched txs" link into the ledger, and that link's filters cannot reproduce every filter of the rule exactly. The numbers themselves are the review-validated counts of sub-transactions and of distinct parent transactions. They always take the `~` prefix and sit in a column always headed `Volume (sub-tx / tx)`, in the HTML report written by the tres-rollup-rules skill of the TRES Finance plugin for Claude Code.